Every MCP host of the main agent may be listed correctly and a Claude Managed Agents (beta) session can still be refused with a 400 error at creation. On `limited` networking, the cause can be a second agent that the main one is able to delegate to, with its own MCP server at, say, `search.example.com`. That host has to be in `allowed_hosts` too, for as long as `allow_mcp_servers` remains `false`:

```python
# Python SDK "networking" value
{
    "type": "limited",
    "allowed_hosts": ["crm.example.com", "search.example.com"],
}
```